**Q: Where does the date in the claude-for-manufacturing Quality Register banner come from?**

It is the oldest `first_recorded_at` value across the register's rows. Every row in the claude-for-manufacturing plugin's quality register stands for one nonconformance report (NCR), and the quality register record contract gives each row a required `first_recorded_at` field, a timestamp with zone. The `ncr-writeup` skill writes it, and the value is kept from the first write, so later updates to the row do not move it. The contract's sample row shows the first write staying put after a later one by `root-cause-capa`:

```yaml
last_written_at: 2026-08-13T15:02:00-04:00
first_recorded_at: 2026-08-12T10:05:00-04:00
```